**The pre-import report in tres-import-contacts**

After filtering a contacts file, the tres-import-contacts skill in the TRES Finance plugin for Claude Code tells Claude to report four things: total rows in the file, rows skipped for a blank name, rows to import, and any duplicates found. Claude then shows a preview table of the first 10 rows that will be imported, with address, name and tags, and asks the user to confirm before proceeding.